Microsoft Entra ID is the token issuer for Azure workloads that use Workload Identity Federation (WIF) with the Claude API. Entra issues the workload a JSON Web Token (JWT). The workload presents that JWT to Anthropic and receives a short-lived Anthropic access token in exchange. The setup keeps one shape on every Azure platform, including VMs, VM Scale Sets, App Service, Functions, Container Apps and Azure Kubernetes Service (AKS).